**Who can shut down a dormant MCP Interest Group, and what happens to its docs and channels? I'd hate to see the material vanish.**

Core Maintainers or Lead Maintainers may retire a Model Context Protocol Interest Group that is no longer active or no longer needed. That rule comes from SEP-2149 (MCP Group Governance and Charter Template, Final, created 2025-01-15). An Interest Group is the group type that facilitates discussion and gathers requirements, as opposed to a Working Group, which produces deliverables.

As for the material, retirement means the group's documentation is archived and its channels are marked inactive. The same treatment applies whether the retired group is an Interest Group or a Working Group.